**Getting a skill evaluated on claude.ai**

Tomás writes grant applications for a community theater. He keeps a spreadsheet where he pastes Claude's drafts and scores them by hand, trying to judge whether the proposal instructions he uploaded are working.

On claude.ai, Claude can evaluate his custom skill (a folder with a `SKILL.md` file of instructions that Claude loads for matching tasks) by using `skill-creator`. That skill, from Anthropic, runs another skill on agreed test prompts, shows the results, and helps with revisions.

Tomás needs two steps:

1. Open his skills at claude.ai/customize/skills/yours and check that `skill-creator` is turned on.
2. Ask Claude to evaluate his skill, for example: "Evaluate my grant proposal skill."

In chat, `skill-creator` takes the test prompts one at a time and shows the results in the conversation.